Claude Fable models (Fable 5.2, Fable 5.1, and Fable 5) come as a standard part of Max plans, Ultra plans, premium seats on Team plans, and premium seats on legacy seat-based Enterprise plans. Subscribers on these plans and seats may spend up to 50% of their weekly usage limits on Fable models without paying anything extra. That usage is taken from the plan's regular weekly limits, and the three Fable models consume those limits faster than other Claude models do.